Tomás, a freelance developer, pays for Claude Max himself and runs Claude Code from that account. A client forwarded him Anthropic's explanation of model training for Claude for Work and the Anthropic API and asked him to confirm that it describes his setup.

It does not. Anthropic explains personal data in model training separately for commercial and consumer products. The commercial explanation covers offerings such as Claude for Work and the Anthropic API. Claude Free, Pro and Max are consumer products, and Claude Code falls under the consumer explanation when it is used from an account on one of those plans. Because Tomás signs in to Claude Code with a Max account, he should look up Anthropic's consumer-product article in the Privacy Center and answer his client from that, not from the commercial one.